**Q: I'm new to this. What do I have to do to get Claude Code Action running on my repo by hand, using Anthropic's API directly?**

First, check your role: manual setup of Claude Code Action (`anthropics/claude-code-action`, the GitHub action that lets Claude answer questions and implement changes on pull requests and issues) requires you to be a repository admin. With that access, there are three steps.

1. Install the Claude GitHub app on your repository from https://github.com/apps/claude.
2. Add authentication to the repository's secrets, either `ANTHROPIC_API_KEY` or `CLAUDE_CODE_OAUTH_TOKEN`.
3. Copy the workflow file `examples/claude.yml` from the action's repository into your own repository's `.github/workflows/` directory.

If you would rather not store a static API key at all, the action also supports Workload Identity Federation.